The Console workflow for Claude Managed Agents (beta) runs in three stages. First, the developer configures the agent in the Claude Console's visual builder. Second, the inline session runner starts a test session so that the behavior can be checked. Third, the agent ID and environment ID are copied from Console and referenced in code when creating sessions, as in this Python SDK call:

```python
session = client.beta.sessions.create(
    agent="agent_01J8XkN5uT3vHpLqRfWdY2",
    environment_id="env_01K2mPsT7hNwR4jXuLvCqD8",
    title="My first session",
)
```